**`inference.region` under the `vertex` provider**

`region` is a required key when a self-hosted Claude Managed Agents server uses Claude Models on Google Cloud (Google managed). It takes a location of Google Cloud's Agent Platform that offers the models you use, such as `us-east5`, or the value `global`. Its companion key, `project_id`, names the project that the calls are made in and billed to.

```yaml
inference:
  provider: vertex
  region: us-east5
  project_id: my-project
```